`AnthropicSelfHostedEnvironmentAccess` is the narrowest AWS managed IAM policy sufficient to run a self-hosted sandbox worker on Claude Platform on AWS. Attach it to the principal that the environment worker authenticates as. It grants six named actions and no wildcards: `GetEnvironment`, `ProcessEnvironmentWork`, `GetSession`, `UpdateSession`, `GetSkill`, and `CallWithBearerToken`. The `ProcessEnvironmentWork` action authorizes routes such as `GET /v1/environments/{id}/work/poll`.